Noor, a freelance web developer, watched a friend use Claude Code to produce a clickable HTML page with controls and a live preview. She wants the same ability on her own machine and asks what she has to set up.

What her friend used is the playground skill, and it comes from the Playground plugin, kept at `plugins/playground` in Anthropic's `claude-plugins-official` GitHub repository. Installation consists of adding the plugin to the Claude Code configuration, which enables the playground skill. That skill creates playgrounds, self-contained single-file HTML explorers with controls, a live preview and a prompt to copy. It also includes four templates: `design-playground`, `data-explorer`, `concept-map` and `document-critique`. Noor's task is therefore to add the Playground plugin to her own Claude Code configuration.